**Why can't I resume my own agent?**

*I normally pause and resume agents without trouble in self-hosted Claude Managed Agents. Today one is paused and I can't bring it back. What changed?*

Check who paused it. Anyone who can update an agent is allowed to pause and resume it, with one exception: if risk detection or an administrator did the pausing, only an administrator can resume it.

Risk detection, the feature that flags risky sessions, has an automatic pause option, and turning that option on is also limited to administrators. High-risk sessions created in the last 24 hours count toward it. If either risk detection or an administrator paused your agent, update access isn't enough, and you need an administrator to resume it.